**When pressing a shortcut does nothing, or the wrong thing, in Claude Code for VS Code**

If a key combination has no effect or does something unexpected while you work with Claude Code in VS Code, check whether something else has already claimed those keys. The claim can come from your operating system, as when the Game Overlay on macOS Tahoe and later holds `Cmd+Esc`. It can also come from Claude Code, as when `Ctrl+J` inserts a line break in the prompt box. Either kind of key conflict can make a shortcut of the Claude Code VS Code extension fail.